Chats, projects, files, and memory are four things an app never receives merely because a person signed in to it with a Claude account. A Team or Enterprise owner who wonders whether an employee's Claude conversations reach that app through the sign-in can rule it out. The feature in question is signing in to other apps with Claude, which is in beta.